**Where ECDSA P-384 appears in the tunnel stack**

ECDSA P-384 was named in release 3.0.0 of the Claude Enterprise MCP tunnel stack (December 15, 2026) as the algorithm of a certificate authority, or CA. The statement applied to a CA that the setup component created. That component ran from the proxy image, `tunnel-gateway` `v1.0.0`, in the same release.